Claude's context window, the amount of material that Anthropic's assistant can consider in a single conversation, can ingest 200K+ tokens. That equals about 500 pages of text or more, enough for Claude to take extensive uploaded documents into account together. A larger window of up to 1M tokens is available under two conditions: the plan is Pro, Max, Ultra, Team or Enterprise, and the model in use is a supported one.